Where the activity took place decides which part of the Compliance API a Claude Enterprise reviewer calls. Work done in a session of an app such as Claude Code or Cowork is read through session transcript retrieval. A claude.ai chat, an uploaded file, a project or a project attachment, needed for electronic discovery (eDiscovery), data loss prevention (DLP) enforcement or an account-deletion response, comes from the endpoints that retrieve and delete chats, files and projects.